**Developers keep extending the approved domain list**

An infrastructure admin at a publishing house deployed a short list of domains that sandboxed Claude Code commands may reach. Developers simply add more domains in their own settings, and she has been sending reminders asking them to stop.

Their additions are possible because any settings level can set `sandbox.network.allowedDomains`. A second key locks it: `sandbox.network.allowManagedDomainsOnly`. Claude Code reads this key only from a managed source, the settings an organization deploys, so it has no effect in a user or project file.

```json
{
  "sandbox": {
    "network": {
      "allowManagedDomainsOnly": true
    }
  }
}
```

With the lock on, the sandbox's network allowlist honors only managed allow entries, such as `allowedDomains` and `WebFetch(domain:...)` allow rules from managed settings. Claude Code blocks other domains for sandboxed commands automatically.